**`/cold-start-interview --redo <section>`**

In the ip-legal plugin of Anthropic's claude-for-legal repository, this command re-interviews the user on a single part of the practice profile, the file in which the plugin records how the user's IP practice works:

```
/cold-start-interview --redo <section>
```

The placeholder names the part to revisit. The cold-start-interview skill's closing note lists it alongside an alternative, which is editing the config file directly. That file is plain text and lives at `~/.claude/plugins/config/claude-for-legal/ip-legal/CLAUDE.md`.